A video production tool has Claude assemble a shot list. At times the session stops to wait on the app, and editors want to say "favor the outdoor scenes" during that wait.

The shot list runs as an outcome in Claude Managed Agents (beta), which means a `user.define_outcome` event set the deliverable and rubric. The editor's note is a steering `user.message`. Ordinarily a session waiting on the client, shown by `stop_reason: requires_action`, accepts only settle events and answers such a message with a 400. With async tools, the steering message is usually accepted in that state. In the Python SDK, the setting appears on session creation:

```python
session = client.beta.sessions.create(
    agent=AGENT_ID,
    environment_id=ENVIRONMENT_ID,
    async_tools={"type": "enabled"},
    title="Shot list",
)
```

Acceptance is usual and not guaranteed, so the app should still handle a 400. The exception covers `requires_action`; a session paused at `budget_reached` still rejects steering.